**`rollupInternalTransfersOnly` (TRES Finance rollup rule field)**

`rollupInternalTransfersOnly` is an optional field on a TRES Finance rollup rule, false by default. Setting it to true restricts the rule so that only internal transfers are rolled up, and the resulting rollup is paired with its inflow. The system then sets two more fields as well: `mergeWithInflowTx` and `runInternalTransferClassificationOnRollups`. The field appears in the RollupRule reference of the tres-rollup-rules skill for Claude Code.

```json
"rollupInternalTransfersOnly": true
```